A managing partner at a small injury firm is vetting a software vendor and asks a simple question: does the company that sells AI tools rely on AI for its own daily work? For EvenUp, which builds an AI platform for personal injury law firms, Anthropic's customer case study gives an answer. It reported that more than 200 EvenUp employees were using Claude Enterprise internally, Anthropic's offering for putting Claude to work across an organization. It also reported that Claude Code was spreading through EvenUp's engineering organization. This internal use sits alongside the product itself, where Claude models do the reading, extraction and reasoning on case records, and EvenUp adds personal injury data, domain expertise and automated workflows on top.